**Q: Most of our app relies on Claude's fallback middleware, but one batch of older calls was written around the `fallbacks` parameter. Do we have to rewrite those?**

Not necessarily. Both approaches can live in one application as long as they never meet on the same request. Client-side fallback is the beta SDK middleware that retries refused requests on your listed models. Because `fallbacks` does the same job, a client with that middleware raises an error on any request that includes the parameter, before the request is sent.

You have two ways forward:

- Keep `fallbacks` in the older calls and send them from a client with no middleware.
- Send them through the middleware client, and delete `fallbacks` from each request first.